While reviewing a colleague's pull request for a virtual book club, Hannah sees that when a member leaves the call, the code only writes a log line. She wonders whether anything should be done about the picture that was showing that member's camera.

The app runs on the Zoom Video SDK for Web, where `user-removed` is the event that fires when a participant leaves. The event-handling guide in the partner-built Zoom plugin, part of Anthropic's knowledge-work-plugins repository, lists cleanup on `user-removed` among its key points: detach the departing participant's video. Its example removes the participant's UI, calls `stream.detachVideo()` with that person's `userId`, and attaches an empty `catch` so that a failed detach is ignored. Hannah can ask for this change:

```javascript
client.on('user-removed', (payload) => {
  payload.forEach(user => {
    console.log('Left:', user.displayName);
    removeParticipantUI(user.userId);
    // Clean up their video
    stream.detachVideo(user.userId).catch(() => {});
  });
});
```